**Worked Example: Customer Interviews with Tracy AI Interviewer**

Suppose a product manager wants to learn how customers use a new feature. Qode's Tracy AI Interviewer, a plugin in the Claude marketplace, lists user research and customer interviews among its purposes, alongside hiring, recruiting and candidate screening. The manager's project therefore falls within what the listing describes. In this example the manager is the host, the person who runs the interview, and has already saved an interview with its fields, which are the items each result should report.

**Reaching customers.** The manager has email addresses for three customers and decides to invite them by email. The alternative would be to switch on a public link and post it anywhere. Before any message leaves, Tracy presents a preview of who will receive what. The manager reads it and confirms, and only then does Tracy act.

**Checking progress.** A host may ask for results at any time, so the manager does not have to wait for all three customers. Imagine that two have finished when the manager asks. Tracy shows, participant by participant, whether the interview was completed, which makes the unfinished one visible. The manager can also read a summary of a participant's answers measured against the chosen fields.

**Counting the cost.** The listing states, "Your first 3 interview results are free." If these are the manager's first results with Tracy AI Interviewer, all three customers' results fall inside that free allowance, and a fourth result would fall outside it.